**Adaptive and interleaved thinking together**

Adaptive thinking matches the amount of Claude's reasoning to what is asked: little or none for a one-fact question, a lot for a tricky bug. A Messages API call in Python requests it like this:

```python
import anthropic

client = anthropic.Anthropic()
response = client.messages.create(
    model="claude-opus-5-6",
    max_tokens=16000,
    thinking={"type": "adaptive"},
    messages=[{"role": "user", "content": "Why might a retry loop never exit?"}],
)
```

Interleaved thinking is a related term about timing. When a model like Claude Opus 5.6 uses tools, it can also think after each tool result comes back.